**We store secrets in Idira Secrets Manager. Can a service prove who it is to the Claude API with an identity from there?**

Yes, through Secure Workload Access (SWA). SWA is the SPIFFE implementation in Secrets Manager from Idira, the company formerly called CyberArk. It gives your service a SPIFFE ID and issues it a JWT-SVID (SPIFFE Verifiable Identity Document), a short-lived JSON Web Token that carries the ID.

On the Claude side, the feature you want is Workload Identity Federation (WIF). Your service exchanges the JWT-SVID from SWA for an Anthropic access token and calls the Claude API with that access token. The SWA Agent has to be running on the service's host.